**Is EFS on Google-managed Claude models unaffected by a BAA, since that's a different platform?**

No, the Business Associate Agreement (BAA) matters there. When you have a BAA with Anthropic, Enterprise Frontier Safeguards (EFS), a beta feature, is not currently available on Claude Models on Google Cloud (Google managed). The same limit applies on Amazon Bedrock.

This connects directly to HIPAA readiness, because HIPAA readiness needs a BAA with Anthropic. If you already run EFS on either of those two platforms, ask your Anthropic account team before you turn on HIPAA readiness, rather than enabling it first and finding out the effect afterward.